**Streaming with tool search: how do I see what Claude is searching for?**

*Claude API, streaming on, regex tool search. Which events carry the search call?*

Two event types do. The tool search tool, which lets Claude search your tool catalog and load only what it needs, first appears as a `content_block_start` event holding a `server_tool_use` block. The search input follows in `content_block_delta` events of type `input_json_delta`, and the pattern is inside `partial_json`.

```sse
event: content_block_start
data: {"type": "content_block_start", "index": 1, "content_block": {"type": "server_tool_use", "id": "srvtoolu_xyz789", "name": "tool_search_tool_regex"}}

event: content_block_delta
data: {"type": "content_block_delta", "index": 1, "delta": {"type": "input_json_delta", "partial_json": "{\"pattern\":\"weather\"}"}}
```

Here the block named `tool_search_tool_regex` has the ID `srvtoolu_xyz789`, and the streamed input decodes to `{"pattern":"weather"}`.